The `document` content block is how a PDF is passed to Claude in the Messages API. Its `source` field tells Claude where the file comes from and takes one of three kinds: a URL, base64-encoded data placed in the request, or the `file_id` of a file uploaded with the Files API. Which of the three kinds can be used is determined by the platform serving the request.